**Reference sheet: government Zero Trust guidance and the breach assumption for agents**

Anthropic's guide "Zero Trust for AI Agents" records that three national governments have already published Zero Trust guidance: Australia, the United Kingdom and the United States.

| Country | Site | Guidance |
|---|---|---|
| Australia | homeaffairs.gov.au | Guiding principles of Zero Trust |
| United Kingdom | NCSC.gov.uk | Introduction to Zero Trust |
| United States | CISA.gov | Zero Trust Maturity Model |
| United States | NSA.gov | Zero-Trust Implementation Guides (ZIGs) |
| United States | NIST.gov | SP 800-207 |

**Deadline.** The guide gives a date for one of the three countries. In the US, all federal agencies are required to adopt Zero Trust by 2027.

**Extending the approach to agents.** The guide says that extending cybersecurity to agentic systems requires some new terminology. One such term is blast radius, which stands for the potential damage if something goes wrong. Two working rules accompany it. The first is proportion: how much an organization invests in security should match an agent's exposure. The second is a posture called "design for breach," under which a team assumes that every agent's blast radius will be tested at some point. That assumption covers all agents, whether their blast radius is small or large.